Two friends compare notes over lunch. Yuki builds a research assistant app and wants her users to pay for their own Claude calls without giving her their keys. Sam works at a consultancy and wants to find tools that can charge his firm's Anthropic account that way. Both ask where to begin.

They are on the two sides of linked billing, available in beta on the Claude Platform since November 17, 2026. Yuki is a third-party platform: she adds support by creating an app in Console and following the steps in the docs. Sam's firm is a Claude Platform customer: it can link its organization from any supported platform, and Sam can find platforms that offer linked billing on Claude Marketplace.